Test data for Anthropic's On-Call Kit, a reference implementation that puts Claude in a team's incident channel, includes fictional incident threads written as chat logs. One of them follows a whole incident in order: the alert fires, the responder offers a first guess ("upstream CI slow?"), investigates, names a root cause, applies a fix ("paused retries; drained.") and resolves once metrics return to baseline. No real outage lies behind it, since the title carries the label "FICTIONAL — test fixture". That thread is `INC-2017.md`, found in the `anthropics/oncall-kit` GitHub repository at this path:

```
test-fixtures/corpus/threads/INC-2017.md
```